`prompts/04-translation-kickoff.md` in the Claude Code Migration Kit tells Claude what to do when `.claude/settings.json` already exists in the target repo. If it carries deny rules for this migration's expensive commands, Claude proceeds silently. That covers the template as adapted per `templates/settings.README.md`, including any dissolve edit the human made at a gate. With an existing file, Claude halts and asks in only two cases: deny rules are lacking entirely, or Claude can't tell whether the human sanctioned what is there.